Implementers of agent skills over the Model Context Protocol (MCP) can learn from working examples as well as from written guidance. SDK components and reference servers show patterns for how skills are discovered and consumed, while specification sections and guidance cover skill authoring along with discovery and consumption. Producing both kinds of material falls within the chartered scope of the Skills Over MCP Working Group.